**Attempt queries and verify queries in /math-proof:siege compared**

The judge sub-agent in /math-proof:siege, part of Anthropic's math-proof plugin for Claude Code, writes queries that independent workers answer each round. Its plan brief describes attempt queries in general and verify queries as one special case of them.

| | Ordinary attempt query | Verify query |
|---|---|---|
| Target | An open question the run flagged: in a result file, as an OPEN ledger claim, or as a gap in the summary | A complete written proof chain |
| First line | Exactly "kind: attempt" | Exactly "kind: attempt" |
| Names | The question it attempts | The [GOAL] entry (headline claim) it audits |
| Asks for | A proof, a refutation, or a reduction to something strictly easier | A step-by-step check of every inference, then an explicit verdict on whether the chain proves the claim exactly as stated |
| Avoids | Surveying, re-deriving known ground, polishing | Retyping or paraphrasing; the argument is copied verbatim with cat or sed |

Both kinds count as attempt queries, which must make up at least half of every round's queries, rounded up. A verify query that comes back positive is entered in the ledger as a PROVED [AUDIT] line giving its locator and the number of the [GOAL] entry it certifies.

Both must also stand alone. A worker receives the query file and then the complete problem statement, without the summary, the ledger, other results or other rounds. Earlier results therefore go inline, while the problem statement is never copied in.

An attempt query may target a question that an earlier round gave up on. The brief treats a verdict of "established: open", or a verdict that the goal is beyond the state of the art, as not final, and tells the judge to reopen it.